A museum's developer wrote one retry loop for every failure met while switching staff to a newer exhibit-notes plugin version. Some switches go through after a wait, and one keeps failing.

The Claude Enterprise Plugins API separates these cases with two content-scan codes in `error.details.error_code`:

- `scan_pending`, status `409`: the version's `content_scan` reads `processing`. Try again after the scan has finished.
- `scan_failed`, status `400`: the scan blocks this version, so it cannot be served to members. One remedy is to choose another version.

Only the first belongs in the waiting loop. The script can look at the version with `GET /v1/organizations/plugins/{plugin_id}/versions/{version}` to see whether `content_scan` still reads `processing`. On `scan_failed` it should stop retrying and pick a different entry from the plugin's history, which `GET /v1/organizations/plugins/{plugin_id}/versions` lists.